**`axt-verify` and leaves that cannot be rebuilt**

`axt-verify`, Anthropic's verifier for the Access Transparency transparency log (beta), rebuilds each event's leaf, its entry in the log, from the served event. When that is impossible, it exits with status `1`. Examples are a documented field that is not a string, a field name that appears twice, and a `type` that is missing or is an unrecognized variant of an Access Transparency type. Rows of other activity types are handled differently: `axt-verify events FILE` skips them without failing them.